**Why two people see different tunnel creation screens**

Two colleagues creating MCP tunnels (research preview on Claude Platform) in the Claude Console can see different controls. The one whose role cannot manage federation rules sees a notice and continues with manually supplied credentials. The other can select a federation rule scoped to `workspace:manage_tunnels`, or create one inline with **Create federation rule**. That option is revealed by switching on **Set up programmatic access**, which starts in the off position. The remaining creation steps match for both.